**My workflow downloads a report in the browser and uploads something later. Why not allowlist the downloads folder for uploads and be done?**

Pages can cause downloads, so that folder's contents aren't fully under your control. If `file_upload` in Claude's browser use tool (`browser_toolset_20260801`) accepts paths from the browser's download directory, each file a page gets the browser to download turns into a file that can be uploaded. Keep a separate, dedicated upload directory holding only what the task calls for.

Dropping the restriction altogether is worse. Claude writes upload paths while it reads untrusted content, and with an unrestricted implementation a malicious page could direct any file your executor can read to a site that the page controls.